An agent that was made earlier with no IAM role will be refused when someone tries to schedule it on Claude Platform on AWS. The response to that Managed Agents scheduled deployment (beta) request is a 400 error. Editing the existing agent is no way out, since roles are assigned only during creation. Create another agent and give it the missing field, `execution_identity`, from the start.